**The simplified schema that Claude receives**

A simplified schema is what Claude gets after an SDK helper for structured outputs has transformed the developer's original JSON schema. Take an integer field that was defined with this constraint:

```
minimum: 100
```

In the sent schema the field is a plain integer, and the SDK has added this text to the field's description:

```
{minimum: 100}
```

The limit reaches Claude as description text instead of as a schema constraint. Most Claude SDK helpers work this way; the Java SDK doesn't transform schemas.